A payments integrator is chasing one bad call from a partner's system to an app served through ngrok. He does not need a long list of everything in the account. He wants to pull up a single item and look at it, and he checks which tools in the ngrok plugin for Claude are built for fetching one thing.

Among the tools on the plugin's Claude marketplace listing, two begin with `gw_get_`:

```
gw_get_connection
gw_get_traffic_inspector_request
```

By their names, the first retrieves a connection and the second retrieves a traffic inspector request. They sit on the same listing that says a user can ask Claude to "see exactly which request failed and why," which is the question the integrator is trying to answer about his partner's call.